A freelance web developer named Tobias has just launched a site for a dental practice. He needs Bing to know about the new site and its pages, and he wants a few old addresses kept out, but he is wary of any tool that might alter a client's settings without asking.

Bing Webmaster Tools by Markifact, a plugin in the Claude marketplace, covers these tasks. According to its marketplace listing, Markifact's Bing Webmaster Tools MCP adds and verifies sites, submits URLs and sitemaps, and blocks and unblocks URLs. On Tobias's worry, the listing is direct: "Every change waits for your approval." So he can add and verify the practice's site, submit its sitemap and block the old URLs, approving each change before it happens.